The manual agentic loop is the version of Claude tool use on the Messages API in which your code sends each request, runs the requested tools and returns their results. It is the right choice over the beta SDK tool runner in four situations. Three concern control: human-in-the-loop approval, custom logging and conditional execution. The fourth is a capability gap, since the runner has no support for async tools, meaning slow tool calls that are answered at once with `status: "running"`. Outside those situations, the runner is the default wherever the SDK has one.